**Matching on findings in a marketplace validation report**

*I'm building a dashboard on top of plugin marketplace validation and I'd rather not parse English error text. Is there something machine-readable? And what if one plugin is broken in three ways?*

Every finding in a validation report from the Claude Enterprise Plugins API carries a stable code. When nothing could be validated, look at `manifest_error_code`. Otherwise each `plugin_errors` entry (a plugin that a synchronization would skip) has an `error_code`, and so does each warning:

```json
{
  "name": "deploy-helper",
  "error": "The plugin has a top-level bin/ directory.",
  "error_code": "marketplace_sync_bin_directory_not_allowed"
}
```

For a plugin with several problems, `error_code` reflects only the first one, while `error` combines the messages for all of them. Group by the code, but display the `error` text so that nobody misses the second and third issues.